**What makes an agent effective? Short list, please.**

*And where can I see it in practice?*

Two Anthropic applications show it well: Claude Code, the coding assistant that runs in your terminal, and Computer Use, the collection of tools that lets Claude interact with a desktop environment. They demonstrate four key principles of effective AI agents:

- **Tool integration and usage:** the agent is connected to tools and puts them to work.
- **Multi-step task execution:** it carries a task through several steps.
- **Environmental interaction:** it acts on its surroundings, such as files or desktop applications.
- **Autonomous problem-solving:** it works out solutions on its own.

Watching for these four in Claude Code and Computer Use can inform how you design an agent yourself.